Building a cursor out of an object's ID is the wrong way to continue a listing in the Claude Platform Compliance API, because cursors are opaque strings to be passed along as received. The loop ends when a response reports `has_more` as `false`. Until then, on endpoints that take `after_id` or `before_id`, the value for the next request is always copied from the previous page, where it appears as `first_id` or `last_id`.